A property-management firm prototyped its tenant-support agent by clicking through the Console. Now a developer wants it under version control, so he copies its name, model and prompt into `agents/support.md`, expecting the next sync to take over the existing agent.

It will not. `ant apply` (Anthropic CLI, `ant` 2.18.0 or later) cannot adopt a Claude Managed Agents resource that was created any other way, whether in the Console, with `ant beta:agents create`, or through an SDK. A file describing such a resource creates a second one, and `claude-lock.json` records the new ID.

He can check the plan before anything changes:

```sh
ant apply --dry-run -v agents/support.md
```

If he applies the file, the new agent is the one under file management. If other files only need to refer to the Console-made agent, they can name it by its `agent_01...` ID.